**Q: Our MCP webhook receiver sometimes gets a later event before an earlier one. We never saw that when polling. Is the server broken?**

That behavior is allowed. In the MCP Events extension (SEP-3415, created 2026-10-05), ordering depends on the delivery mode. Poll (`events/poll`) and push (`events/stream`) deliver events within a single subscription in the order the server produces them.

Webhook delivery (`events/subscribe`) is best-effort on order. Each event is retried independently, so concurrent requests and retries can reorder arrivals. Clients that need ordering use the `timestamp` field on each event.

The poll and push ordering also stops at the boundary of one subscription. No ordering is guaranteed across subscriptions in any mode, so events from two different subscriptions have no promised relative order.